**Why `archived_at` stays the same after a second archive request**

Suppose a script archives the same service account twice through the Claude API. The second response still contains the service account, and its `archived_at` field shows the timestamp from the first archival, not a new one. A retry therefore keeps the recorded archival time of that non-human identity intact. This behavior is the idempotency of the Archive Service Account endpoint, `POST /v1/organizations/service_accounts/{service_account_id}/archive`.